"Building always-on agents," Anthropic's Claude Platform guide from November 13, 2026, names five core primitives in the architecture that surrounds an always-on agent: an event inbox, timers, memory, permissions, and an outbox. An always-on agent is one that manages context across sessions and acts without direct supervision. Its core loop matches that of other agents, so these five primitives, which sit around the loop, are what the guide treats as the distinguishing part.